Describing the input of a Zoom batch transcription job involves a `mode` of `SINGLE`, `PREFIX` or `MANIFEST` and a `source`, which is `S3` in the current spec. The `uri` and `manifest` subfields sit alongside them, as do `filters.include_globs` and `filters.exclude_globs`. AWS credentials go under `auth.aws.access_key_id`, `auth.aws.secret_access_key` and `auth.aws.session_token`. All of these are subfields of the `input` object in a Zoom AI Services Scribe job request (`POST /aiservices/scribe/jobs`), per the partner-built Zoom plugin in Anthropic's knowledge-work-plugins repository.